**Briefing: US and foreign filing in the invention-intake screen**

*Subject:* where `/ip-legal:invention-intake`, the invention-triage skill in the ip-legal plugin of Anthropic's claude-for-legal repository, separates US law from that of other patent offices.

**Eligibility may be easier abroad.** Screen 3 tests subject-matter eligibility under § 101 by asking whether the invention is an abstract idea, natural phenomenon or law of nature. No other screen, the skill says, is as hard, as litigated or as likely to need a specialist. It is also a US standard. The skill states that the "technical effect" test of the European Patent Office (EPO), under Art. 52 EPC, is materially more permissive for software and AI inventions than US § 101 post-*Alice*. The Japanese and Chinese offices, JPO and CNIPA, apply different standards too. An invention with a red flag (🔴) under *Alice* may be perfectly eligible at those three offices. When the team's practice profile includes non-US jurisdictions, Claude's warning includes this sentence: "Don't decline based on US §101 alone if you have EP/JP/CN filing plans."

**Disclosure rules are stricter abroad.** Screen 4 looks at public disclosure and bar dates. In the US, 35 U.S.C. § 102(b) gives a one-year grace period, and the skill marks an invention 🔴 likely barred once a US public disclosure, sale or offer for sale is more than 12 months old. The EU, China, Japan and most other countries have an absolute novelty bar, so any public disclosure anywhere before filing also draws a 🔴. For a business that cares about foreign rights, that is potentially fatal while the US remains open.

**Urgent case.** A public disclosure in the last 12 months is rated 🟡, "clock is running." Foreign rights may be gone already and the US year is elapsing, so the skill directs confirming the date and routing to filing immediately.